**Q: What's it called when one agent checks another agent's output?**

That setup is often called the "Doer-Verifier" agent harness, according to Anthropic's article "Building effective human-agent teams." One agent is given the job of doing the task, and a different agent is given the job of checking the first agent's work. The article says this split often helps with agents, as it does with humans. It appears under the lesson on building trust over time, where one listed practice at Anthropic is telling an agent to use a "verifier" agent to check its work as part of the task.